The beta named `self-hosted-2026-12-01` may not be accepted by self-hosted Claude Managed Agents at release 0.17.0 or earlier, since those releases can refuse it. When a rollback targets one of them, delete the beta from each client that sends it. Make the edit during the period when the clients are stopped, so that they come back up without it.